**Why a failed or stopped subagent's row lingers**

A row that stays visible under Claude Code's prompt input after a background subagent has ended indicates that the run failed or that you stopped it. In those two cases the subagent panel holds the row for 30 seconds before clearing it. If you'd rather not wait out that time, select the row and press `x`.